**Encrypted advice on Claude Sonnet 5.6**

Advice that comes back encrypted is the expected behavior after Messages API code moves to Claude Sonnet 5.6, so plan your handling around that. The change is part of a migration step for code from Claude Haiku 4.5, Haiku 5.5, Sonnet 4.6, Sonnet 5, and Sonnet 5.5. The other half of that step concerns the supplier of the advice, the advisor: if Claude Sonnet 5.6 rejects the one you use, swap in another.